**`compact_20260112` and `CompactBeforeNextTurn()` in Go**

`compact_20260112` is a compaction edit that can appear in the `ContextManagement` param of a request. In the Anthropic Go SDK's tool runner it conflicts with `CompactBeforeNextTurn()`, the method that schedules a summary of the conversation under the `compact-2026-09-04` beta. While `ContextManagement` has that edit, the scheduled compaction is not sent. The next call to `NextMessage()`, or to `NextStreaming()` on the streaming runner, returns an error, and the pending compaction is dropped.